The template skill-bundle marketplace entry in the anthropics/claude-plugins-official README has eight fields: `name`, `description`, `author`, `category`, `source`, `strict`, `skills` and `homepage`. Its `source` object has the type `git-subdir` and adds `url`, `path`, `ref` and `sha`:

```json
{
  "name": "example-bundle",
  "description": "Brief description of the bundled skills.",
  "author": { "name": "Author Name" },
  "category": "development",
  "source": {
    "source": "git-subdir",
    "url": "https://github.com/example-org/sdk.git",
    "path": "packages/agent-skills",
    "ref": "main",
    "sha": "<commit sha>"
  },
  "strict": false,
  "skills": [
    "./skill-a",
    "./skill-b",
    "./skill-c"
  ],
  "homepage": "https://github.com/example-org/sdk"
}
```